**`check-gateway` sends no vault credential**

`cma-server check-gateway` tests an MCP gateway for self-hosted Claude Managed Agents by sending it valid and invalid agent tokens, the short-lived JWTs that name an agent. The command never includes a vault credential, which is a secret stored in a Managed Agents vault. This limits which receivers it can pass against. If the receiving MCP server or gateway requires a vault credential before it lists tools, every run fails. Test a receiver of that kind in a session instead.